**Confirming that a Slack workspace paired with Claude Tag**

After clicking **Launch Claude** at the end of the pairing dialog, an admin can check two places to see that the new Slack workspace is linked to the Claude organization. One is the **Channels** tab, where the workspace now has its own row. The other is the **Connected workspaces** list on the **Slack** page, where a successful Claude Tag pairing shows the workspace marked **Active**.